A two-person company sells a spreadsheet-formula explainer to engineering teams at software firms. Its Claude bill grows with every heavy user while the subscription price stays flat. On sales calls, the founders notice that most buyers already pay Anthropic for Claude usage of their own.

Linked billing, a beta feature of Claude Platform OAuth, was built for this mix of users. It lets a customer with its own Claude organization pay, through that organization, for the Claude usage that happens inside the product. The founders register an OAuth app for the explainer, each customer links its organization to that app once, and the back end then picks the payer on every Claude API request.

The fit depends on the audience: it suits products whose users are mostly Claude Platform customers. The founders' own organization must also pay Anthropic directly, through prepaid credits or invoiced billing.